**Our company pays for Claude Enterprise. Is there an API that shows which employees took which Claude Academy courses?**

Yes. Send a GET request to `https://api.anthropic.com/v1/organizations/academy/enrollments`, the List Academy Enrollments endpoint. Each item it returns describes one member's progress in one Claude Academy course. Authenticate with an Admin API key that carries the `read:academy` scope.

Only Claude Enterprise organizations can use it. Claude Platform (Claude Console) organizations can't, and neither can organizations that have HIPAA readiness enabled. The results cover current members only, and only enrollments that count toward your organization, which is usually the one the person was signed in to when enrolling. Entries can vanish without notice, for instance when someone leaves the organization or deletes their Claude Academy data.